Sam suspects that the many tools and skills loaded into his documentation agent take up much of its context window, the space holding what the model reads. He has been estimating sizes by hand. `ClaudeSDKClient` in the Claude Agent SDK for Python reports it directly: the async method `get_context_usage()` returns a `ContextUsageResponse` breaking down usage by category, by skill, and by tool. It includes the data that the `/context` command shows in an interactive Claude Code session.

```python
from claude_agent_sdk import ClaudeSDKClient


async def show_usage(client: ClaudeSDKClient):
    usage = await client.get_context_usage()
    print(usage)
```

Producing the breakdown involves extra traffic. Claude Code makes several token-counting API requests to compute it, and none of them appear in the message stream, so Sam won't see them among the messages he logs.